Reviewing a pull request that ports a no-thinking Python call to a model that rejects thinking-off settings comes down to three value changes plus the ID. The token limit should climb from 4096 to 20000, effort should fall from `"high"` to `"low"`, and the old type (`"disabled"` on Claude Sonnet 5, `"between_tools"` on Claude Sonnet 5.5) should become `"adaptive"`. With those edits, the Messages API request for Claude Sonnet 5.6 reads:

```python
client.messages.create(
    model="claude-sonnet-5-6",
    max_tokens=20000,
    thinking={"type": "adaptive"},
    output_config={"effort": "low"},
    messages=[{"role": "user", "content": "..."}],
)
```